**Every condition is met, yet no MCP App is listed**

Imagine a developer who has confirmed the tool's `_meta`, the connector and the account, clicked **Refresh tools list** for the connector, and reloaded Claude on the web, but still sees none of their MCP Apps on the Artifacts page. The remaining explanation may be that their organization lacks access to entry points, the marks on connector tools that let people open apps from that page. Each user's organization needs this access, and Claude shows no error when an app goes unlisted.